**Q: CRM is always stale because nobody logs anything. Fix in Claude?**

Try `crm-autopilot`, a skill in the Claude Small Business plugin (Pro, Max, Ultra, Team or Enterprise plans). It keeps your CRM up to date from your emails, calls and meetings, and it flags deals that have gone quiet. Default tools include HubSpot, Salesforce, Zoho CRM, Gmail, Google Calendar and Zoom, along with Emergent, Monday.com, Notion, RingEX Chat and Trello. For a different CRM, point the skill at it while customizing the plugin. The larger `/grow-pipeline`, `/speed-to-lead` and `/reactivate` skills each run `crm-autopilot` as one of their steps.